When a tool's provider goes away mid-session, deleting its entry from `tools` looks natural but changes what earlier reasoning was signed against on preserved-thinking models such as Claude Fable 5.2. Keep sending the definition for the rest of the conversation, and answer any further call to it with a normal "not available" error. To tell Claude the tool is gone, append a `role: "system"` message containing a `tool_removal` block, which the Claude API offers in beta `mid-conversation-tool-changes-2026-07-01`.